# Knowing a Dataset Before Analyzing It: The explore-data Skill

The data plugin in Anthropic's knowledge-work-plugins GitHub repository contains a skill named explore-data. It produces a comprehensive data profile of a table or an uploaded file, so that the shape, quality and patterns of the data are understood before analysis starts. It is invoked as follows:

```
/explore-data <table_name or file>
```

The skill's description lists four occasions for using it: meeting a new table or file, checking null rates and column distributions, spotting quality issues such as duplicates or suspicious values, and deciding which dimensions and metrics to analyze.

Structure comes before any analysis. At the level of the whole table, the skill poses five questions. How many rows and columns are there? What is the grain, meaning what a single row stands for? What is the primary key, and is it unique? When was the data last updated? How far back does it go?

Each column is then assigned to one of seven categories. An Identifier holds unique keys, foreign keys or entity IDs. A Dimension is a categorical attribute used for grouping or filtering, such as status, type, region or category. A Metric is a quantitative value used for measurement, such as revenue, count, duration or score. Temporal columns hold dates and timestamps, for example `created_at`, `updated_at` or `event_date`. Text columns are free-form fields such as a description, notes or a name. Boolean columns are true/false flags, and Structural columns contain JSON, arrays or nested structures.